Picking up tools stage by stage and applying each to one's own creative work is how learners progress through Claude Academy's course on AI for creators. Every stage contributes another tool to the set. Together, the tools let a creator determine whether and how to use AI in their practice. The course organized in this staged way is "AI Fluency for Creative Work."